The Claude API's beta Update Federation Rule endpoint, `POST /v1/organizations/federation_rules/{federation_rule_id}`, checks the references in a request. Any service account or workspace that the update refers to must exist in your organization. If a reference is invalid, for instance a `target` naming a service account that your organization does not have, the request is rejected with a 400 error.